`write:compliance_review_cases` is the scope on Claude Platform that permits responding to a Safety Case through the beta Safety Cases API. Its counterpart, `read:compliance_review_cases`, permits listing and reading both Safety Cases and Safety Notices. Neither has to be requested: a Console Admin API key receives the pair automatically, provided the key is created while the Safety Cases API is available to the organization.